Every morning a newsroom's agent is supposed to summarize overnight tickets, but after the host restarted, Renée found the schedule gone. She had asked for it to be saved, and no rejection came back.

Her app uses the TypeScript Agent SDK, where `CronCreate` schedules a prompt on a 5-field cron schedule in local time. Jobs are session-scoped by default. Setting `durable` to `true` requests persistence to `.claude/scheduled_tasks.json` so the job survives restarts:

```json
{
  "cron": "0 7 * * *",
  "prompt": "Summarize overnight tickets",
  "durable": true
}
```

It is a request, not a guarantee. Durable scheduling isn't available in every session, and where it isn't, Claude Code accepts `durable: true` but creates a session-only job. Renée should read the `durable` field in the tool's output, which shows whether the job persisted.